Clicking through the storage console, a reviewer for an apartment-listing writer hunts for a folder whose name starts with `wrkspc_` and finds only long hexadecimal names.

In Enterprise Frontier Safeguards (beta) on Claude Platform, a Transcript is the readable copy of a message in a Safety Case, and the case file gives its exact location in `transcripts[].object_key`:

```json
"object_key": "transcripts/flagged/4da8b33b-8235-3151-ffb5-1e5cc2230505/MESSAGE_SOURCE_PUBLIC_API_SAMPLING_CALL-msg_01XFDUDYJgAACzvnptvVoYEL.json"
```

The folder under `transcripts/flagged/` carries the workspace's UUID, which is different from the `wrkspc_` ID in `workspace_id`. When the messages name no workspace, the folder is called `default`. Copying the key from the case file avoids the search.

Two outcomes leave nothing to open. The key is `null` if Anthropic kept no copy, and the object can be absent from the bucket even when a key is given.